**Questions and answers: what IRC staff said about their Claude pilot**

The International Rescue Committee (IRC) piloted offline health dashboards built with Claude Enterprise in Burkina Faso. Anthropic's customer story quotes two staff members: Kristy Crabtree, global lead of technology for programs, and Banny Attiey, Measurement Advisor.

**What did Crabtree find most exciting?**
She named, as one of the most exciting parts, the use of information that the IRC already held. The work, she said, will let the organization "turn data we already had but couldn't visualize into something we can actually use to make the decisions that we want to make."

**Did the field teams want to continue?**
Yes. Crabtree reported that the Burkina Faso teams understood the pilot would conclude and wanted to keep going anyway. Her explanation was: "They can no longer do without the insights these analyses provide."

**How was the IRC thinking about AI adoption more broadly?**
"We've given a lot of thought to the best approaches and options for adopting and integrating artificial intelligence into our workplace," Attiey said. With adoption seeming to move so quickly, Attiey explained, the focus was on guiding AI's use better and on ensuring its security, reliability and integrity.

**What lesson did Crabtree draw from the pilot?**
"The lesson from Burkina Faso is not simply that AI can make analysis faster," she said. "It's that, when paired with local expertise and appropriate safeguards, it can help teams turn existing information into earlier action—strengthening how programs respond to the needs of the people and communities they serve."